A game studio evaluates its Claude-driven character dialogue with a home-made runner. When a request fails, the script sends it again immediately in a tight loop and records nothing about the failed attempt. The results file looks clean whether a run needed zero retries or dozens.

Before hill-climbing on this eval, meaning iterating changes against its score, the developer should confirm two things about request retries. They should back off with jitter, waiting between attempts with some randomness added to the delay. They should also be counted instead of silently absorbed, so the number of extra attempts is visible in the run's records. The studio's script fails both conditions. The `runner-scaffold.mjs` eval runner scaffold asserts this retry behavior by default, while a user-supplied runner like this one needs the check done on its own.